**Walkthrough: preparing for a meeting with Notion's Meeting Intelligence skill**

Meeting prep means gathering context from several places and turning it into a pre-read and an agenda. Anthropic's December 2025 article on skills and Model Context Protocol (MCP) servers shows how Claude handles it with two components. Notion's Meeting Intelligence skill defines which pages to search, how to structure outputs and what sections to include. A Notion MCP connection searches, reads and creates pages.

**Find.** First the skill identifies the relevant pages, including projects, previous meetings and stakeholder info. Anthropic calls this discovery, and says a meeting prep skill might specify an order: the project page first, then previous meeting notes, then stakeholder profiles. A research skill might similarly say to start with the shared drive, cross-reference against the CRM, and then fill gaps with web search.

**Retrieve.** The MCP connection searches Notion and brings back the content.

**Structure.** The skill organizes two documents, an internal pre-read and an external agenda.

**Save.** Both documents are written to Notion by the MCP connection, organized and linked.

**Check.** Finally, the skill ensures the outputs match formatting standards.

The alternation between the components fits Anthropic's hardware store analogy. MCP is like having access to the aisles, and a skill is like the helpful employee who guides a customer through a repair, points to the right supplies and shows proper technique. Anthropic's claim is that Claude must guess what the user wants when a skill's context is absent, and that a skill lets it follow the user's playbook.